Yuki, a designer on a Mac, lets Claude Code operate her screen to tidy exported images. She granted access to her image editor, yet Claude could not click an icon in the Dock or a file on the desktop.

The explanation is a change to computer use, the feature through which Claude clicks in apps, on macOS. Since Claude Code 2.1.243 (August 25, 2026), clicking the desktop, the Dock or a Finder window has required granting Finder through the access dialog, like any other app. Access to the image editor does not cover those three areas. Yuki needs to grant Finder in the access dialog before Claude can click the Dock, the desktop or a Finder window. If she leaves Finder ungranted, Claude cannot click them.